The `idle` status of a Claude Managed Agents (beta) session doesn't prove that the agent's job is complete. A workflow run, meaning one execution of an agent-written program that coordinates many agents, can still be open at that point. While a run is running, expect the session to stay `running`; a paused run doesn't hold it there. The budget shows the pattern: the session goes idle with stop reason `budget_reached` while the paused run remains open. Treat the work as unfinished until that run ends.